**Q: How do I tell Claude that one argument of my MCP tool has to be a whole number within a range, and that another can be skipped?**

Describe both in the tool's `inputSchema`. In the MCP TypeScript SDK, also usable from plain JavaScript, `inputSchema` is an object of `zod` fields that tells the client each input's type, range and default. The `roll_dice` tool in Claude's MCP server quickstart covers both cases, with `z` coming from `import { z } from 'zod';`:

```js
inputSchema: {
  sides: z.number().int().min(2).max(100).describe('Number of sides per die (2-100)'),
  count: z.number().int().min(1).max(10).default(1).describe('How many dice to roll (1-10)'),
},
```

Here `sides` is a whole number from 2 to 100. `count` is a whole number from 1 to 10 that is optional and defaults to 1. The object goes in the second argument of `server.registerTool`, next to `title` and `description`.